**`--api-key-stdin` and `--auth-token-stdin` in the `ant` CLI**

`--api-key-stdin` makes `ant`, the Claude API CLI, read its API key from standard input, and `--auth-token-stdin` does the same for an authentication token. In version 2.0.0 they are among the replacements for the removed `--api-key` and `--auth-token` flags. Both read all of standard input, so a command using either takes its request body from flags. A secret manager's output can be piped directly in:

```bash
op read op://vault/anthropic/api-key | ant --api-key-stdin models list
```